**Q: Writing firewall rules for a self-hosted Claude Managed Agents server. What are the basic outbound destinations?**

The server reaches only a defined set of destination types. The core ones are:

* Your inference provider, which is the service answering model calls (the Claude API by default).
* The database that the server uses.
* The services that issue the credential for model calls, when the server obtains that credential from a service.
* A cloud provider's model-listing service, when your inference provider lists models on a separate service.

The last two apply only under those conditions. Other destinations, such as allowed MCP servers, allowed Git hosts, or an OpenTelemetry collector, come from your configuration. Workers, the programs that run the agent's tools in sandboxes, need separate rules.